Swim coach Marcus forgot his watch at morning practice and also spotted a wrong weight entry from last week. Since Claude on his Android phone already charts his activity, he asks it to log the swim and fix the number.

Claude can't make either change. Its access to Health Connect, Android's centralized platform for health and fitness data, is read-only: Claude can read health data but cannot write or modify entries in Health Connect. Marcus has to add the swim and correct the weight outside Claude. He can still ask Claude to analyze the data, for example "How active have I been this week?", and view trends in native charts.

These health features are in beta on Pro, Max and Ultra plans only, require Android 14 or later, and are currently limited to users in the US. Claude is not a medical device and cannot provide medical guidance.